Some agents run commands that need the whole internet, and a list of allowed hosts won't cover them. Self-hosted Claude Managed Agents on Kubernetes can open the public internet and a DNS server to its sandbox pods, alongside your servers and the dispatcher. Whatever sandbox code can read, it can then send out, so this is acceptable only if the agents see no sensitive data and no untrusted content. If they see either, a narrower mode should be chosen ahead of the install. The value in `cma-values.yaml` is `egress.mode: publicInternet`.